# Lifecycle events in a Managed Agents session on Amazon Bedrock

A Managed Agents session on Amazon Bedrock (beta) records its history as events, which `GET /anthropic/v1/sessions/{session_id}/events` lists. Several event types report on the state of the session and its threads and carry no conversation content.

**Thread state.** A session has a primary thread and can have child threads. `session.thread_status_terminated` marks a thread that has ended and will take no more input. `session.thread_status_rescheduled` marks a thread that met a transient error and is retrying by itself. Each of these events is emitted on the stream of the thread it describes. When that thread is a child, the event is also cross-posted to the primary stream, so a client watching only the primary stream still sees it.

**Configuration.** `session.updated` is emitted when an update to the session changed one field or more. The new configuration takes effect from the next turn. The event's `processed_at` is the moment the update was applied, and `sent_by` identifies the caller behind the update, or is null if no caller was recorded.

**Usage.** `session.usage` arrives periodically. It is a snapshot of cumulative usage and tracked list cost, so it describes the session's totals so far and not the amount since the previous snapshot.

**Deletion.** `session.deleted` is emitted once the session has been deleted. It terminates any active event stream, and no event for that session comes after it.

The two kinds of ending differ in scope: a terminated thread event closes one thread to input, while a deleted event ends all event output for the session.